Batch and copy requests to Google Cloud can touch objects that the request doesn't show, as long as the self-hosted Agent Proxy's identity can reach them. The method and path limits on a Claude Tag bundle miss this, since they look only at what is visible in the request. In Claude Code's self-hosted Agent Proxy, the remedy is a best-effort block: any one block type refuses batch requests, while some Cloud Storage copies are covered by the `storage` type. Block types are set in `SELF_HOSTED_AGENT_PROXY_BLOCK_DANGEROUS_CLOUD_CALLS`.